**Q: New to paying for Claude. Where do I read up on which plan to pick, how to handle my subscription, and how much I can use it?**

A: Go to the Claude Help Center and open the collection called "Pro, Max, and Ultra plans". A collection is a group of help articles on one subject, and this one covers the three things you listed: comparing Claude's paid plans, managing your subscription, and understanding usage limits. Its address is https://support.claude.com/en/collections/5953830-pro-max-and-ultra-plans. The articles are sorted into four smaller groups named General, Pro plan, Max plan, and Ultra plan, so you can browse the general material or go straight to the plan you are considering.